**When a scripted `mcpdo` call needs an answer**

A script or coding agent that drives the experimental MCP Inspector client `mcpdo` gets no inline prompt if the MCP server asks a question partway through a call. When there is no TTY, or when `--format json` is set, the daemon keeps the call parked and the command comes back with an identifier for the question. You can then reply from any shell by passing that identifier to `mcpdo elicitation/respond`. The result to look for is `elicitationPending`, and the identifier it carries is the `elicitationId`.